Keeping Claude Code (local mode) away from cloud providers, LLM gateways and custom base URLs, and refusing sign-ins to any other organization, is the effect that the HIPAA example's README in anthropics/claude-code gives for one group of four managed settings keys. That group comes from the setup page for a HIPAA-ready organization and is carried into the sample file `settings-hipaa.json`. Its members are `allowedProviders`, `forceLoginOrgUUID`, `forceLoginMethod` and `cleanupPeriodDays`.